# Where to take a Claude Code problem that has no documented fix

When a Claude Code problem isn't covered by the troubleshooting pages, the right channel depends on what kind of problem it is.

**"Something in my setup seems wrong."** Run `/doctor` inside Claude Code. This command performs a setup checkup.

**"I'm not sure my MCP servers are working."** Run `/mcp` to see the status of MCP (Model Context Protocol) servers.

**"I want Anthropic to know about this problem."** Use `/feedback` within Claude Code. It reports problems directly to Anthropic.

**"Has anyone else hit this?"** Look through the GitHub repository at https://github.com/anthropics/claude-code, where you can check for known issues.

**"Can Claude Code do this at all?"** Ask Claude directly about its capabilities and features.

**"My account, bill or subscription is the problem."** These matters follow a separate route: contact Anthropic support instead of working through the Claude Code steps above. The article "How to get support" at https://support.claude.com/en/articles/9015913-how-to-get-support lays out the steps and explains who can reach a human agent on each plan.

| Need | Channel |
| :- | :- |
| Setup checkup | `/doctor` |
| MCP server status | `/mcp` |
| Report a problem to Anthropic | `/feedback` |
| Known issues | `anthropics/claude-code` on GitHub |
| Capabilities and features | Ask Claude |
| Account, billing, subscription | Anthropic support |